Correction is level 1 of the four consequence levels in the Code of Conduct for Anthropic's anthropics/claude-code-action repository. It applies to the use of inappropriate language or other behavior deemed unprofessional or unwelcome in the community. The consequence is a private, written warning from community leaders that clarifies the nature of the violation and explains why the behavior was inappropriate. A public apology may be requested.